Amara looks after spending for a legal-research product and wants proof that repeated prompt prefixes are being reused. A teammate pointed out that one field in Claude's responses is always empty and declared everything healthy.

That conclusion may be wrong. The field is `diagnostics` in the Claude Messages API (`POST /v1/messages`) response, which holds request-level diagnostics. It is `null` in two different cases: when the request did not supply `diagnostics`, and when it did and no prompt-cache divergence was detected. A null therefore says something about the cache only if the request asked for diagnostics. Amara's team needs to confirm that their requests include `diagnostics` before reading anything into it.

In Python, where `body` is the request sent and `message` the parsed response:

```python
if message["diagnostics"] is None:
    if "diagnostics" in body:
        print("no prompt-cache divergence detected")
    else:
        print("diagnostics not requested")
```